A platform engineer looks after the route between her company's Claude Desktop installs and its inference provider. Responses stream back piece by piece, and sometimes a stream goes quiet. She wants to set the idle limit herself for the whole fleet.

Claude Desktop v1.44121.1 (2026-09-02) added a managed configuration key for this: `inferenceStreamIdleTimeoutSec`, the stream idle timeout. It takes an integer number of seconds. That name is the MDM key, deployed through a plist or the registry on computers under device management.

In JSON, used for a local configuration file or bootstrap remote configuration, the `inference` prefix becomes the parent object, giving `inference.streamIdleTimeoutSec`. She fills the placeholder with her chosen number:

```json
{
  "inference": {
    "streamIdleTimeoutSec": "<integer>"
  }
}
```

The key first shipped in v1.44121.1, so devices need that release or later.